Amara's cost tracker at a film post-production house fetches Claude Enterprise usage once, stores the rows, and never looks at that period again. A producer noticed that a fresh report for November 2026 shows a higher total than the tracker does and asked whether the studio was billed extra.

It was not. On December 22, 2026, Claude Enterprise cost and usage reports, available through the Usage and Cost Analytics API and the Claude Enterprise Analytics API, began showing some costs during the month instead of after it closes. These are not new charges, but November and December 2026 totals can be higher than in reports saved earlier.

Amara should request both months again and replace her saved rows rather than add to them. The reloaded data can also contain `null` in `model`, `product` and `context_window`, so her loader must accept that.